To use the Claude Agent SDK's Simple Chat App demo once `npm run dev` has started it, point a browser at http://localhost:5173. Port 5173 is where the demo's frontend runs, and that frontend is built with Vite and React. The other local port used by `simple-chatapp` in anthropics/claude-agent-sdk-demos, 3001, is for the backend.